**I've done OAuth plenty of times. For the Zoom plugin's Rivet starter, I assume the redirect URI in the Marketplace has to be an exact match and I need to declare scopes for whatever APIs I call?**

Both assumptions hold. The required Marketplace wiring in the Zoom plugin's Rivet getting-started pattern (Anthropic's knowledge-work-plugins repository) says the OAuth redirect URI must exactly match `installerOptions.redirectUri` plus the callback path behavior, so account for the callback path too. `installerOptions` is the OAuth installation object passed to `TeamChatClient`, and its `redirectUri` comes from `RIVET_REDIRECT_URI` in that example. On scopes, the app must include every scope needed by its `endpoints.*` calls, meaning the Zoom API calls made through Rivet's typed wrappers.